Prompts that are hardcoded in a codebase can be moved into the managed prompt system of Langfuse, the open-source LLM engineering platform, and given versioning and labeling along the way. The job involves inventorying the prompts the codebase contains and transferring them to Langfuse. Claude Code users get both parts from the prompt migration skill in the Langfuse plugin.